**Keeping an agent's code execution and data within the perimeter**

Code execution, sensitive files, packages, services and data can all remain inside an enterprise's perimeter while an agent works on them. For Claude Managed Agents there are two places where this tool execution can happen: the customer's own infrastructure, or a managed sandbox provider. Anthropic's name for the feature that covers both arrangements is the self-hosted sandbox, launched in public beta on May 19, 2026.